An architecture firm has finished a library renovation, and its office manager, Lena, plans to share the news on three networks. She asks whether one text can simply be pasted into all three.

The draft-content skill in the marketing plugin of Anthropic's anthropics/knowledge-work-plugins repository treats the platforms differently. A LinkedIn post gets professional framing, with paragraph breaks for readability. A Twitter/X post is concise, punchy and within the character limit. An Instagram post uses visual-first language, is story-driven and includes a hashtag block, meaning the hashtags grouped together.

Lena's renovation news would therefore come out as three different drafts. She names the platform when she asks for a post, and after a draft the skill has Claude ask whether she wants a variation for a different channel, which is her opening to request the next one.